# How to open a Managed Agents session stream with live previews

Claude Managed Agents sessions publish their activity through the Stream Events endpoint, which is listed in the beta part of the Claude API reference. These steps open that stream and turn on partial output.

**1. Build the path.** Send a GET request to `/v1/sessions/{session_id}/events/stream`, with the session's identifier string in place of `{session_id}`. The response is a series of server-sent events of type `BetaManagedAgentsStreamSessionEvents`.

**2. Add headers as needed.** All three are optional: `anthropic-version` takes a string, `anthropic-beta` takes an array of AnthropicBeta values, and `anthropic-workspace-id` takes a string.

**3. Ask for deltas.** A delta is a preview sent while an event is still being produced. Setting the optional `event_deltas[]` query parameter makes this connection receive `event_start` and `event_delta` messages ahead of the event itself. Repeat the parameter to preview more than one type:

```http
GET /v1/sessions/{session_id}/events/stream?event_deltas[]=agent.message&event_deltas[]=agent.thinking
```

**4. Handle each type differently.** Previews arrive only for the types you named, and the two accepted values do not behave alike:

| Value | What the preview gives you |
|---|---|
| `agent.message` | `content_delta` fragments of the reply |
| `agent.thinking` | a start signal only, showing that extended thinking has begun |

The thinking preview is concluded by the `agent.thinking` event itself.

**5. Replace the preview with the final event.** Deltas are best-effort, so text assembled from fragments may be incomplete. When the final event is produced it holds the complete content, and that is the version to display and store.